Home inspectors use a field app that consults a long checklist, calls a scheduling tool, and sometimes attaches a photo of a crack or a leak. The developer wonders whether reusing the checklist across calls restricts the choice of model, or rules out tools and photos.

It does neither. Prompt caching, enabled on the Claude Messages API with `"cache_control": {"type": "ephemeral"}`, is supported on all active Claude models, and it works alongside other API features such as tool use and vision.

Two changes break the cache, however. One is changing whether there are images in the prompt, as when a text-only inspection gains its first photo. The other is modifying tool use settings between requests. Keep tool settings steady during an inspection, and expect a cache break when images appear or disappear. The response's `cache_creation_input_tokens` and `cache_read_input_tokens` fields show the effect.